A `404` from a Claude API request to regenerate an organization webhook signing secret can mean that the beta header is missing. Without the header, `POST /v1/organizations/webhooks/{webhook_endpoint_id}/regenerate_signing_secret` answers exactly as though there were no such API. The same status also comes back when Anthropic has not yet enabled organization webhook endpoints for the organization. The header that every such request must carry is:

```
anthropic-beta: webhooks-2026-10-07
```